**Three notifications around a running MCP request**

The Model Context Protocol (MCP) is built on JSON-RPC 2.0, in which a notification is a message that expects no response. Specification version 2026-07-28 defines three notifications for stopping work, reporting on it and logging about it. Each is identified by its `method` string and has its own params type.

*Cancellation.* The method `notifications/cancelled` takes a `CancelledNotificationParams` object. Only `requestId`, of type `RequestId`, is required. A `reason` string and a `_meta` object of type `NotificationMetaObject` may be added.

*Progress.* `ProgressNotification`, with the method `notifications/progress`, is an out-of-band message that tells its receiver how a long-running request is advancing. Its `params` cannot be omitted and follow `ProgressNotificationParams`. Two fields are mandatory there: `progressToken` (a `ProgressToken`) and `progress` (a number). The number `total`, the string `message` and `_meta` are optional.

*Logging.* `LoggingMessageNotification` carries a log message from server to client under the method `notifications/message`. It includes `jsonrpc: "2.0"` and required `params`, typed `LoggingMessageNotificationParams`. The notification and its params type are both deprecated as of protocol version 2026-07-28, under SEP-2577. They stay in the specification for at least twelve months, and the deprecated features registry covers them.

| Method | Params type | Required params |
|---|---|---|
| `notifications/cancelled` | `CancelledNotificationParams` | `requestId` |
| `notifications/progress` | `ProgressNotificationParams` | `progressToken`, `progress` |
| `notifications/message` (deprecated) | `LoggingMessageNotificationParams` | `level`, `data` |